A public aquarium's developer had been drafting her own script to produce certificates for the connection between claude.ai and the tank-maintenance server. A Claude Enterprise MCP tunnel on Docker Compose ships a setup component for this. It can create a certificate authority (CA) and the proxy's server certificate, then add the CA with an Owner's setup token through the tunnel certificate API, which is in beta.

The `setup` service runs the `tunnel-gateway` image, set in `PROXY_IMAGE`, with its own entrypoint and profile:

```yaml
setup:
  image: ${PROXY_IMAGE:?}
  entrypoint: ["/setup"]
  command:
    - init
    - --api-url=https://api.anthropic.com
    - --output=dir:/data
    - --transport=relay
    - --tunnel-id=${TUNNEL_ID:?}
    - --tunnel-domain=${TUNNEL_DOMAIN:?}
    - --skip-token
    - --register-ca
  volumes:
    - ./data:/data
  profiles: ["setup"]
```

With the setup-token option, the CA key is in the deployment, and the token's holder can add or revoke a CA on the tunnel.